**The six Claude Tag API settings**

The Claude Tag API, a beta for Claude Enterprise organizations that configures Claude in Slack, defines six settings:

- `enabled`
- `instructions`
- `model`
- `environment_id`
- `guest_policy`
- `reply_mode`

Requests and responses treat them differently. Each of the six is optional in a request, so a caller sends only the ones that it needs. A response always holds all six, regardless of how many the request included.